**Claude apps gateway changes in Claude Code 2.1.352**

The Claude apps gateway had its defaults updated in Claude Code 2.1.352. To stay on an older Opus or Sonnet after that update, set `ANTHROPIC_DEFAULT_OPUS_MODEL` or `ANTHROPIC_DEFAULT_SONNET_MODEL`. The release also improved the `/model` command behind such a gateway, so that it shows the Opus, Sonnet and Haiku versions that the gateway offers.